An organization on a Team plan may want Claude to be usable in Slack only by people who hold a Claude account in that organization, leaving out workspace members who have none. Claude Tag supports this everywhere except Slack Connect channels, which the limit doesn't cover. An Owner makes the change by going to **Claude's access**, the **Channels** tab, the **Slack** row and then the **Advanced** tab, where the option is called **Restrict to your organization**.